"Which model do I even begin with?" asks a developer whose new agent will book venues, email caterers and track RSVPs for corporate events. He has no test results yet, only a list of Claude models and a deadline.

Claude Platform has a recommended starting point for most agent workloads: the newest Claude Opus model, left at its default effort. Effort is the per-request level that trades cost against intelligence. Among the models Anthropic measured, the newest Opus is Claude Opus 5.5, whose default is `medium`.

That choice is a baseline, so he then measures it on his own workload, using real event requests and recording cost per completed task. Before adding other models to the trial, he checks each one's requirements, since some, such as Claude Fable 5.2, have data retention requirements.